**Aren't refusals just another kind of error?**

*I've been shoving refusals into my Claude eval's error log next to tool exceptions and grader crashes. They all mean "no useful answer", right?*

They belong in different places. A refusal is a graded outcome, so it gets a row in `results.jsonl`, with its failure class recorded in `grade` or in the row's `meta`.

Tool exceptions and grader crashes are harness failures, and an errors sidecar such as `errors.jsonl` is fine for them. They must not occupy the `(case, rep)` slot in `results.jsonl`, where rep is the repetition of that case. Resume skips every `(case, rep)` that is already written there, so a harness failure stored as a result row would never be re-run. It would also score a plumbing problem as a model failure.